**Briefing for IT and admins: shared MCP servers in Claude Code**

Anthropic's changelog for Claude Code announces a new managed setting named `managedMcpServers`. With it, an organization can provide MCP servers to every Claude Code user, so that all of them have the same servers from day one. The entry files the change under the department "IT and admins" and lists three account types: Team, Enterprise and API.

**What the setting provides.** The servers that `managedMcpServers` delivers are HTTP or SSE MCP servers. Those are the two kinds that the announcement names, and they go to every user in the organization.

**How entries are written.** Each entry in `managedMcpServers` takes the same shape as an entry in `.mcp.json`. An administrator who already knows how a server is described in `.mcp.json` has no second format to learn for the managed setting.

**What is skipped.** A shared shape does not mean that every entry carries over. Any entry that names a command to run is skipped, so putting such an entry in `managedMcpServers` does not provide that server to anyone.

**Checks before a rollout.** An admin should first confirm that the account type is Team, Enterprise or API. The next check is that each intended server is an HTTP or SSE server. The last is that no entry depends on a command to run, since Claude Code passes over those entries in this setting.